**Retrying a plugin's unfinished dependency install in Claude Code**

A freelance web developer installed a plugin while working from a train. Now `claude plugin list` shows `The packages it lists are not installed` beside it, and parts of the plugin don't work.

The words `are not installed` mean the dependency install can run for this Claude Code plugin but didn't finish, for example because it failed or timed out. To retry, she runs the `claude plugin update` command that the note gives, in her shell:

```shell
claude plugin update formatter@my-marketplace
```

Updating the plugin from `/plugin` inside a session also retries. If the retry fails, its output gives the cause.

There is one exception. While `CLAUDE_CODE_DISABLE_NONESSENTIAL_TRAFFIC` is set, both `claude plugin update` and `/plugin` skip the retry and report that the plugin is at its latest version.